**`PLAN_PROMPT`: output instructions for a plan mode agent**

`PLAN_PROMPT`, the prompt that the Claude Cookbook chief of staff notebook sends to a Python Claude Agent SDK agent running with `permission_mode="plan"`, carries three instructions that make the plan easy to capture in code. Banning the Write tool prevents detours through the file system. Asking for the plan directly in the response keeps it flowing through the message stream. Wrapping it in XML tags allows clean extraction from a response that may be verbose.

```text
1. **DO NOT use the Write tool** - Output your plan directly in your response text
2. **DO NOT save to any files** - I will handle saving the plan myself
3. **Wrap your ENTIRE plan inside `<plan> </plan>` XML tags** in your response
```